"How do I get the answers out?" asked a developer on a school quiz platform. His bulk submission of question-writing prompts to Claude had finished, and he had guessed at a method called `results`, which got him nowhere.

The Claude Ruby SDK has no `batches.results`. For a Message Batch (many Claude API requests submitted together), Ruby reads the output through `results_streaming`, which takes the batch ID and is iterated with `each`:

```ruby
client.messages.batches.results_streaming(batch.id).each do |entry|
  puts "#{entry.custom_id}: #{entry.result.type}"
end
```

Each `entry` carries the `custom_id` that he assigned to the request and a `result` describing the outcome. Entries arrive in any order, so he matches them to his quiz topics by `custom_id`. The `type` values are Symbols such as `:succeeded`, not strings.